**Q: A teammate left, and I inherited our Claude API spend. Their cost plan has a whole part on ideas they *rejected*. Why write those down?**

So that you don't have to argue them again. The cost profile and plan from a Claude API cost-optimization pass deliberately lists each lever (a way of cutting spend, such as batch processing) that was skipped and the reason, including levers dropped because they aren't available on your platform. The same document should give you the starting assumptions (scope, quality bar and baseline), the token profile showing where the spend sits, and the levers that were chosen, each with the measured expectation it carries. Read the skip reasons before proposing one of those levers again.